**Can a `/comps` analysis mix LTM figures for some companies with fiscal-year figures for others?**

Not under the command's quality checklist. Before delivery, the `/comps` command in Anthropic's anthropics/financial-services repository requires "Consistent time periods (all LTM or all FY)." Either basis is acceptable, last twelve months or fiscal year, but the whole peer group in the comparable company analysis has to use the same one. The checklist also requires that sanity checks pass, which it spells out as margins being logical and multiples being reasonable. Both items are to be cleared before Claude hands over the output.